During a design review, Wen suggests that the easy way to carry Model Context Protocol (MCP) messages over a second transport would be to copy the whole specification and rewrite the copy for gRPC. A teammate recalls that the protocol's designers weighed that idea.

The rationale of SEP-1319, the MCP proposal created on 2025-08-08, argues against it. Keeping separate, parallel specifications for each transport, for example one for JSON-RPC and another for gRPC, would bring significant maintenance overhead and would risk the versions becoming inconsistent. The proposal instead separated payload definitions from RPC methods, describing this as the most direct and non-disruptive path to its goals. The payload, such as `CallToolRequestParams`, is defined in a transport-agnostic way, and a protocol-specific wrapper, such as the JSON-RPC `CallToolRequest` object, describes how it is sent.